**Q: Somebody deleted one of our scoped API keys last week. Can I still find out what it was called and what scopes it had?**

The Compliance API keeps a record of the deletion. Call `GET /v1/compliance/activities` and filter for the `scoped_api_key_deleted` type, which is logged when a scoped API key is deleted:

```
GET /v1/compliance/activities?activity_types[]=scoped_api_key_deleted
```

The activity gives you `api_key_id`, the tagged ID of the deleted key, and `api_key_name`, the name it had. A `scopes` array lists the scopes the key held, but that field is optional and may not appear on a given record. The activity also includes an `actor` object.